**I turned on `strict: true` in the Messages API and my validator still rejects some of Claude's tool calls. I wrote the schema by hand, if that matters.**

It matters. Strict tool use makes Claude's input match the schema you sent, so the schema has to say what your validator (the backend code that checks each call) says. Handwritten schemas drift from validators, and a call can then satisfy one and fail the other. If the schema types a license number as a plain string with no pattern, "PE 46196" passes it, while a validator demanding PE- and five digits turns it away.

Write the rules once, in the validator, and generate the schema from there. That validator is usually a Pydantic class in Python and is usually written with Zod in TypeScript.